Lucía manages a small event-rental company and is careful about what gets added to her customer records. She asks which changes she will hear about in advance when she requests that a meeting be recorded.

Step 5 of the log-call example in the crm-autopilot skill, part of Anthropic's small-business plugin, is the approval gate, and it treats two HubSpot writes differently. The creation of a new contact is announced before writing. In the sample data, Claude says that Ben Rivera isn't in HubSpot and that it is creating the contact and associating it to the Acme Q2 Expansion deal.

The call activity itself is written inline, because the user explicitly asked to "log this call". Lucía would therefore hear about the new contact before it is written, while the call record follows directly from her own request.